A member can be signed out of Claude everywhere while keeping their place in the organization. On the Claude platform, the request that does this is `POST /v1/organizations/users/{user_id}/sign_out`, known in the beta organization Users API as Sign Out User. Taking the person out of the organization altogether is a separate operation, handled by Remove User.